One sentence is all the root cause of a general ledger (GL) versus subledger break is allowed in Anthropic's GL Reconciler agent plugin. It must name a side, say what that side did and give the reason, following the template "⟨side⟩ ⟨did what⟩ because ⟨reason⟩". The rule comes from the break-trace skill in the `anthropics/financial-services` repository, which tells Claude to phrase each traced cause this way.